A handoff memo marked "CHECK WITH [PROFESSOR] BEFORE RELYING" puts the duty to check in on the student, while the professor's review stays informal. That label belongs to the configurable flags supervision style. A memo that bears just the standard AI-assisted label, reviewed by the professor through whatever structure the clinic already has, comes from the lighter-touch style. Both treatments are defined for memos written by the `/semester-handoff` skill, which ships in the legal-clinic plugin of Anthropic's claude-for-legal repository.